Before a budget meeting, a finance controller wants hard numbers from another financial company that paid for AI tools. His director keeps asking how long it takes for such spending to earn itself back.

Anthropic's case study on IG Group, an online trading and financial services firm using Claude for Work, lists five results. Productivity rose by 100% in certain cases. Analysts saved 70 hours weekly through AI-assisted analytics and query handling. The payback period on IG Group's AI investment was less than 3 months. Speed-to-market saw triple-digit improvements. Outsourcing costs fell significantly.

The controller should keep the conditions attached when he quotes these. The 100% figure applies to certain cases, not to every team, and all five results are as reported in Anthropic's case study. The under-3-month payback is the figure that answers his director's question directly.